Every month end, a finance team's .NET reporting job builds a huge transaction workbook, and every month it strains the server's memory. The developer who owns the job wants to write the rows out one after another without holding the whole workbook at once.

The skill that fits is `devexpress-office-file-api-excel-export`, part of the DevExpress Office & PDF File API plugin in the Claude marketplace. According to its listing, the skill is for building .NET applications with the DevExpress Excel Export Library, which does streaming generation of Excel files with a low memory footprint. The listing says to use it when generating large Excel reports and when writing rows sequentially, which describes the month-end job. The plugin lists Excel Export separately from its Spreadsheet area.